**Claude Fable 5.2 thinking blocks and accounts**

Claude Fable 5.2 thinking blocks, the reasoning content in its Messages API responses, depend on the account that produced them. The Claude API drops Claude Fable 5.2 thinking blocks that another account produced. This affects systems that store conversations and replay them through a different account. Replay each stored conversation through the account that produced it, or through an account linked to that one.